**I'm the admin. A user sent a message in a new conversation as advised, but still sees "Importing a claude.ai export needs a newer version of this app". Should I delete the old Claude CLI binary to force a clean download?**

Don't delete it. In Claude Desktop on third-party (3P), the Claude CLI binary is the helper program behind conversations and claude.ai imports, and your user's conversations keep running on the earlier version until the new download succeeds. Leave that version where it is. When this message persists after the user has sent a message and waited for the reply, follow the troubleshooting titled "Workspace or Claude CLI fails to download". The message occurs only on Claude Desktop versions before 4.23118.0.